Credentials, API keys and tokens should never be saved in a Claude Managed Agents memory store, the public beta feature that keeps small text files across sessions; vault `environment_variable` credentials are the place for them. If a token was written anyway, delete the memory and then scrub each historical snapshot (memory version) that holds it. The same scrubbing step serves PII and user-deletion requests. It is called redaction, and each Python SDK call handles one version, chosen by its ID:

```python
client.beta.memory_stores.memory_versions.redact(
    version_id, memory_store_id=store.id
)
```